**About to paste my Anthropic Terraform provider debug output into a team chat thread. I skimmed the top and my credentials were masked. Good to send?**

Hold off until you've checked the whole log. Masked credentials show that redaction worked where it applies, and it applies to a defined set of values. With `TF_LOG_PROVIDER=DEBUG`, the provider redacts its own credentials and schema-sensitive fields in the API requests and responses that it logs.

A secret outside that set can still be readable. It might sit in a field that the schema doesn't mark as sensitive, or be included in an error message. Go through those parts of the log yourself, and share it only after that check.